**Q: I'm new to this. I put a custom rate limit on a workspace and now want to undo it. Do I set it to zero?**

Send `null`, not zero. In a request to the Claude API's Set Workspace Rate Limits endpoint (`POST /v1/organizations/workspaces/{workspace_id}/rate_limits/{rate_limit_id}`), `value: null` clears the workspace override for that limiter type, and the workspace falls back to the organization limit:

```json
{
  "limits": [
    {"type": "tokens_per_day", "value": null}
  ]
}
```

An integer `value` does the opposite: it sets the override. The accepted range runs from 0 to 9007199254740991, so 0 is a valid limit value and would be stored as an override instead of removing one. Changes take effect within about an hour.